**Q: I changed several Workspace settings in one Claude API call and got a 503 with `change_outcome_unknown`. I always assumed an error meant nothing was saved. Is it safe to resend?**

Resending is the right move, but the assumption doesn't hold here. When Update Workspace (`POST /v1/organizations/workspaces/{workspace_id}`) returns `change_outcome_unknown` in `error.details.error_code` with HTTP status 503, some of the request's changes may have been saved while others were not.

Send the same request again to finish the update. Changes that were already saved aren't repeated, so you don't need to work out which parts succeeded or trim them from the body first.